Hannah sets up laptops for a team of developers, and one of them wants to work through the Kotlin version of the Model Context Protocol (MCP) weather server quickstart. She needs to know what to install before handing the machine over.

The Kotlin MCP weather server requires JDK 17 or higher. Both `java` and `gradle` have to be installed. Java can be downloaded from the official Oracle JDK website at https://www.oracle.com/java/technologies/downloads/. To verify the Java installation, Hannah runs:

```bash
java --version
```

If the reported version is below 17, the machine does not meet the requirement and needs a newer JDK. Gradle is needed because the project is initialized with `gradle init`. The quickstart also assumes that the developer is familiar with Kotlin and with LLMs like Claude.